**What does create_before_destroy buy me on a service account?**

*Someone told me to add it before renaming an Anthropic service account in Terraform. A federation rule targets the account. Why would a rename need a lifecycle setting?*

With the Anthropic Terraform provider, a new name replaces the service account. The setting controls the order: Terraform creates the new account and updates the federation rule before it archives the old account.

```hcl
lifecycle {
  create_before_destroy = true
}
```

Add that block to the service account first. Next, set `deletion_protection = false` on the account and apply that change alone. Then change the name and apply. Finish by setting `deletion_protection = true` and applying once more.